**Reading only the sales schemas for a sales question**

Suppose one Agent Skill describes finance, sales and marketing data, and a user asks about sales metrics. Claude needs the sales schemas for that request and has no use for the finance or marketing material. To let Claude skip the unrelated content, the author puts each domain in its own file and links those files from `SKILL.md`, the Skill's main instruction file. Token usage stays low and the context window stays on topic. This approach for multi-domain Skills is the domain-specific organization pattern.